A config generator at a solar-panel installer writes every value it knows into one YAML file, secrets included. After the developer fed it the keys that protect the quoting agent's stored credentials, the server refused to start.

Both encryption key settings of a self-hosted Claude Managed Agents server on PostgreSQL are environment only: finding either one in the settings file stops startup. They belong in these variables:

* `CMA_STORE__CREDENTIALS_ENCRYPTION_KEY` holds the current key, 32 random bytes in base64, which encrypts credentials stored in the database. The Docker Compose and Kubernetes installs set it.
* `CMA_STORE__CREDENTIALS_ENCRYPTION_KEYS_RETIRING` holds earlier keys that the server can still decrypt with during a key rotation. It works only when the current key is set.

The developer removes `credentials_encryption_key` and `credentials_encryption_keys_retiring` from the generated `store` section and supplies them through the environment.